**Is there a v2 of the Anthropic TypeScript SDK for API version 2026-10-21?**

I heard the Python package went to 2.0.0 for the new Claude API version, so I figured TypeScript did the same. What number should I be looking for?

**Answer:** The numbers differ by language. For TypeScript, the target is `@anthropic-ai/sdk` 1.0.0, the first release of that package to use Claude API version `2026-10-21`. Python's `anthropic` package reaches the same API version at 2.0.0. If your project also depends on a platform package such as `@anthropic-ai/bedrock-sdk` or `@anthropic-ai/vertex-sdk`, move it to v1 in the same upgrade. Test against `2026-10-21` and ship the upgrade with your breaking-change fixes.